**Removing old tool results from a long session**

During a long agent session on the Claude API, results from earlier tool calls fill the context. They can be dropped automatically when input tokens pass a set threshold, while a chosen number of recent tool uses stays in place. The context editing strategy that does this is `clear_tool_uses_20250919`, configured through `trigger`, `keep` and `clear_at_least`. Context management was a beta feature in the Claude Cookbook tutorial dated May 22, 2025. The demo settings below trigger at 5,000 input tokens and retain the last 2 tool uses.

```python
context_management={"edits": [{
    "type": "clear_tool_uses_20250919",
    "trigger": {"type": "input_tokens", "value": 5000},
    "keep": {"type": "tool_uses", "value": 2},
    "clear_at_least": {"type": "input_tokens", "value": 2000},
}]}
```